The `chat_cowork_unified_metrics` object in a Get Connector Usage row (`GET /v1/organizations/analytics/connectors`, Claude Enterprise plan, API key with the `read:analytics` scope) has two parts. Its `chat` part reports a connector's use in chat conversations, and its `sessions` part reports use in Cowork sessions. Both count only activity recorded while members had Chat and Cowork unified turned on, meaning Cowork's features inside claude.ai chat. Where Chat and Cowork unified is not available, the object is omitted from the response.

```json
"chat_cowork_unified_metrics": {
  "chat": { "distinct_conversation_connector_used_count": 0 },
  "sessions": { "distinct_session_connector_used_count": 0 }
}
```